Westlaw Deep Research, as the `cocounsel-legal:deep-research` skill in the CoCounsel Legal plugin describes it, searches Westlaw's database of caselaw, statutes, and administrative decisions. It returns a written research report that explains, analyzes, or synthesizes relevant authority. The skill characterizes it as an agentic process that mirrors the methodology of human researchers and uses Westlaw's proprietary tools to systematically analyze content available on Westlaw and Practical Law.